Glaze recipes change all the time at a pottery studio. New ones are invented, old ones get a different firing temperature, and failed ones should vanish. The developer of the studio's assistant wants Claude to look after these notes itself and wonders how much file handling that covers.

The memory tool, available on Claude 4 and later models, gives Claude four kinds of operation on the files in its memory directory: it can create them, read them, update them and delete them. That matches the life of a glaze note from first test to retirement.

None of these operations happens on Claude's side, because the tool is client-side. Claude sends a request, and the studio's application carries it out against its own storage and reports back in a `tool_result` block. A discarded recipe disappears only when the application's code performs the deletion that Claude asked for.